**Q: My agent connects to an MCP server with OAuth, and the credential lives in a Claude Managed Agents vault. Does the platform refresh it?**

Yes, for that credential type. Since May 6, 2026, vaults in Claude Managed Agents support background refresh of credentials whose type is `mcp_oauth`. A vault holds the credentials that an agent authenticates with, and `mcp_oauth` is the type for OAuth access to an MCP server.

Check how your credential is stored. The background refresh support added on that date names `mcp_oauth` specifically, so confirm that yours uses this type before you rely on it.